**Skipping permissions on the lead carries over to teammates**

Starting a Claude Code session with `--dangerously-skip-permissions` puts it in `bypassPermissions` mode, and if that session leads an agent team, the teammates it spawns start in `bypassPermissions` too. You have no option to give an individual teammate a different mode at the moment it is spawned. The general rule is that a new teammate takes the lead's permission mode, except that `dontAsk` on the lead yields Manual. This concerns agent teams, an experimental feature that is disabled until you set `CLAUDE_CODE_EXPERIMENTAL_AGENT_TEAMS=1`.